Only a fixed list of headers and JSON fields gets through the filter in front of a car-rental company's outbound API traffic. Its fleet-support agents run on self-hosted Claude Managed Agents 0.15.0, and the developer wants to know which entries the list needs before the upgrade.

Two additions are required when upgrading from 0.16.0 or earlier with a proxy that filters requests to the Claude API:

- the `anthropic-beta` header
- the `thinking.block_binding` field

If the filter blocks either one, model calls from the new release can fail.

Suppose another team owns the proxy and won't change it. The fallback in that case is to turn off earlier thinking in self-hosted Claude Managed Agents. Settings changes of that kind go in the new release's files, prepared while the old release keeps running.